Priya maintains an internal document tool and has three jobs waiting: add logging, support .pptx files, and investigate a failing test. She has been handing them to Claude Code one after another, and each job waits for the previous one to finish.

She doesn't need to queue them. Claude is lightweight, so she can spin up several copies of Claude Code, assign each a different task, and let all three work simultaneously, much like a team of virtual software engineers on one project.

One precaution matters. Instances that share the same files may edit them at the same time and produce conflicting or invalid code. Priya gives each instance its own copy of the project through Git worktrees, which are complete copies in separate directories, and merges the finished branches afterward.